**How the loop handles the advisor tool**

The advisor tool, which lets the executor model consult a more capable model, is the one tool in Anthropic's computer-use-best-practices quickstart that is not defined in `computer_use/tools/`. It runs entirely on Anthropic's side and has no client-side `execute()`. The loop declares it in the `tools` array and appends an advisor-usage section to the system prompt, covering timing guidance and how to weigh the advice. It renders the advice in dim text and round-trips the result blocks on later turns. A short reminder is appended to a tool result after this many turns without an advisor call:

```python
cfg.advisor_reminder_interval
```